Life after the integrated development environment (IDE), the use of agents on 20 million lines of code, and the reasons the fundamentals still apply were the three themes announced for a conversation between Anthropic's Boris Cherny and Spotify's Niklas Gustavsson. Gustavsson is Spotify's Chief Architect and VP of Engineering, and Cherny created Claude Code. The interview appeared in the Office Hours series under the title "Asynchronous coding and the end of the IDE with Spotify."